**Which parts of finance work does Anthropic's Claude Cowork webinar actually cover? I run FP&A at a mid-sized company and want to know if it's relevant before I watch.**

It is aimed at teams like yours. Anthropic's on-demand webinar "How finance teams use Claude Cowork" shows how FP&A (financial planning and analysis) and controllership teams are using Claude Cowork in four areas: forecasting, variance, close and consolidations. Among the teams shown is Anthropic's own finance team, and how that team uses Cowork is one of the listed topics. The featured speakers are both from Anthropic: Lisa To, Head of Finance Systems and Transformation Office, and Tim Ross, Finance AI Product Lead.